**Q: I've carried a pager for years, and what worries me about Anthropic's On-Call Kit is a bot tidying up quiet incidents. If a thread goes silent, Claude closes it out, right?**

A: No, the kit never lets Claude close an incident. In the On-Call Kit's state machine (anthropics/oncall-kit), an active incident goes stale when it has been quiet past the policy window. The kit permits Claude to flag an incident stale only on three independent signs of abandonment, and the evidence has to be posted along with the flag. The README describes the flag this way: "It is a nudge, never a closure." From there a person acts. A human posting an update returns the incident to active, and a human closing it moves it to resolved.